**Q: I've done plenty of binder screens. In Binder Gauntlet's PD-L1 sample, I take it 5IUS is there as a tighter-binding positive control at the same face as native PD-1?**

That's correct. PDB entry 5IUS is a 2.9 Å X-ray structure of human PD-L1 in complex with an engineered high-affinity PD-1 variant. The Binder Gauntlet sample in Anthropic's life-sciences repository fetches it as `target/5IUS.cif` and uses it as the second positive control, showing the same PD-L1 face bound more tightly. The sequence for that control is cut from the entry's PD-1-variant chain. The natural-partner positive control comes from a different entry, 4ZQK, which holds human PD-1 in complex with human PD-L1.